A graphic designer drafts three options for a client's toolmaking business: the family's last name, a nod to a well-known university, and a badge built around a flag. The client's counsel runs them through `/ip-legal:clearance`, the first-pass trademark skill in the ip-legal plugin of Anthropic's claude-for-legal repository. Its knockout table has a bar for each. According to the table, "primarily merely a surname" is flagged when the mark reads as someone's last name to the relevant consumer. False connection covers a mark that falsely suggests a connection with a person, institution or national symbol, and is flagged when the mark invokes a specific identifiable person or institution. Prohibited matter covers flags, coats of arms, insignia and specific prohibited categories, and is flagged when the mark contains such an element. The attorney makes the final call.